**Q: How many supports per task on a below-level social studies worksheet in `k12-lesson-differentiation`?**

The number falls as the worksheet goes on. Rule R7 of the social studies reference in Anthropic's `k12-lesson-differentiation` skill has every level's worksheet sequence its tasks with progressive cognitive demand. For the below-level tier it limits embedded scaffolds, meaning supports printed directly on a task, such as an organizer, sentence support or annotation prompt:

| Task | Embedded scaffolds | Pattern |
|---|:-:|---|
| Task 1 | Up to 2 | Scaffolded |
| Task 2 | Up to 1 | Guided |
| Task 3+ | 0 embedded | Independent |
| Exit ticket | 0–1 | Mastery check |

The stated goal is a true fade of 2 → 1 → 0, not cosmetic variation across tasks that are all equally dense with supports.